When participants drop out of contact, information that matters for endpoint evaluation is lost, and the validity of the study becomes a potential issue. To address that risk, a trial protocol should state what follow-up consists of, how long it lasts, and how loss to follow-up and missing data will be kept to a minimum. These instructions come from Section 7.3 of `FDA-Clinical-Protocol-Template.md`, the protocol template included with the clinical-trial-protocol skill in the anthropics/healthcare GitHub repository.